Explaining in text which element of a design needs changing can take a whole paragraph, and there is a shorter way: click the element and say the feedback aloud. One condition applies, which is that the device has dictation turned on. With that in place, selecting "comment" and clicking into the comment box makes speech show up as though typed. Nate Parrott, a product designer at Anthropic, described this method for Claude Design, Anthropic's beta visual tool, in July 2026.